**What a Claude Tag session has, and what it shares**

A session is the unit in which Claude Tag does its work for a Slack thread. Every session gets an isolated sandbox that comes with a standard set of preinstalled tools. The mapping to Slack is direct: two threads mean two sessions, and each of those sessions has a sandbox of its own.

A new session has no repositories checked out. It clones a GitHub repository when the request names one that an admin granted to the channel. The clone brings the repository's instructions for Claude along with the code, from these locations:

- `CLAUDE.md` at the repository root
- `.claude/CLAUDE.md`
- files matching `.claude/rules/*.md`
- skills in the `.claude/skills/` folder

The first three load on the turn after the clone, and nobody has to mention them in a prompt for their guidance to take effect. The skills load as well, so Claude can use them in sessions that have the repository.

Sandboxes and repository files therefore differ in scope. A sandbox belongs to one session. The files belong to the repository and reach all sessions that work in it, from any channel. Suppose one thread in a feedback channel investigates a bug in `acme/data-pipeline` while a thread in an engineering channel updates the docs in that same repository. The two run in separate sandboxes, yet both receive that repository's instruction files and skills.

Editing these files takes write access to the repository, and anyone who has that access can change them.